`stream.attachVideo()` is the Zoom Video SDK for Web method that displays a participant's video. It belongs to the media stream, which an app gets from `client.getMediaStream()` after joining. In the Zoom plugin's navigation guide, the call takes the participant's user ID and a quality setting, `VideoQuality.Video_360P`. It is awaited and returns an element, which the app then places on the page by appending it to a container.

```javascript
const element = await stream.attachVideo(user.userId, VideoQuality.Video_360P);
container.appendChild(element);
```